**Getting a more polished webpage or illustration from Claude Opus 5.6**

Simple-looking webpages, artifacts, and 3D scenes are what Claude Opus 5.6 produces when nobody asks for more. Anthropic's testing found that even a simple request for polish made a large difference, especially for illustrations and graphics. Expect output tokens to rise by roughly 15–40 percent and the request to take considerably more time. To get the polished result, add the words `Make visuals look better.` to the `user` message that asks for the visual work.